**Is `issuer_id` mandatory when listing WIF rules, and how can I tell that an archive call worked?**

The filter is optional. With the Anthropic Python SDK and an `org:admin` OAuth token, pass `issuer_id` to see only the Workload Identity Federation rules tied to one issuer, or omit it for an unfiltered list. The endpoint responds with `{"data": [...], "next_page": "..."}`, which is a page of rules plus the cursor for the following page. The archive call takes a rule ID and returns the rule, including its `archived_at` field:

```python
client = anthropic.Anthropic()

rules = client.organization.federation.rules.list(
    issuer_id="fdis_01ABCDEFabcdef0123456789XY"
)
for rule in rules:
    print(f"{rule.id}: {rule.name}")

archived = client.organization.federation.rules.archive("fdrl_01ABCDEFabcdef0123456789XY")
print(f"archived_at: {archived.archived_at}")
```